**Code review: a Python helper that triages Inference hooks errors**

An engineer wrote this helper for entries copied by hand from **Recent errors** on the Inference hooks settings page. Inference hooks (Claude Enterprise only) send prompts and tool calls to your AI security server for a verdict, and a circuit breaker stops enforcement after sustained failures attributable to that server.

```python
def triage(error_type, category):
    ours = category == "webhook_error"
    return {"our_fault": ours, "counts_toward_breaker": ours}
```

**Comment 1: category doesn't decide the breaker.** Six types carry `webhook_error`, and only four of them count. `DlpWebhookTransportError` and `DlpWebhookBlockedError` don't, and neither does `DlpWebhookRelayError`.

**Comment 2: shadow mode is missing.** There, verdicts are returned but a deny blocks nothing, and no error counts.

**Comment 3: `our_fault` overclaims.** A network problem on Anthropic's side can appear as `DlpWebhookTransportError` · `webhook_error`. Failures inside Anthropic's systems appear as `DlpWebhookRelayError` · `relay_error`, and your server usually wasn't contacted.

**Comment 4: keep slow and broken apart.** A timeout error means that the verdict missed the timeout you set. A transport error means that the connection never delivered a complete answer: it was refused or reset, the TLS handshake failed, or the hostname didn't resolve or resolved to a private address.

Revised:

```python
COUNTS = {
    "DlpWebhookTimeoutError",
    "DlpWebhookStatusError",
    "DlpWebhookResponseError",
    "DlpWebhookDisallowedAddressError",
}

def counts_toward_breaker(error_type, shadow_mode):
    return not shadow_mode and error_type in COUNTS
```

**Comment 5: don't infer a trip from the rate.** **Failures per minute** includes network and DNS errors that never trip the breaker, so a large number can sit beside an empty **Circuit breaker tripped** field.